While auditing a documentation repository, Olga watches Claude Code call one tool, then another, then another, each as its own step. She wonders whether Claude could group related calls together.

Code Mode is the Claude Code feature for this. Tools are what let Claude act, for example by reading files or running commands, and Code Mode lets Claude make several tool calls in one step. Claude writes JavaScript that makes the calls, and Claude Code runs that JavaScript in the session.

Olga doesn't author the script herself: Claude is the writer and Claude Code is the runner. She should keep in mind that Code Mode is an experimental feature.